`model is not supported` came back the moment a developer at a podcast network tried to save his show-notes agent with a recently released Claude model. He hadn't started a session yet, and he checked the model ID for typos twice.

On a self-hosted Claude Managed Agents server with `inference.provider` set to `anthropic` or `bedrock`, that save-time failure means the server hasn't found the model. Those two providers normally discover newer models from the provider's model list, so there are two causes to check.

First, the server may be unable to read the list. With `bedrock`, look at the list permissions and `inference.list_models`; with `anthropic`, a gateway in `ANTHROPIC_BASE_URL` might not serve the list. A model entry lets the server use the model without it. Second, Amazon Bedrock may list the model under another ID, which is fixed by mapping the model ID.